**How Anthropic's weekly sales digest developed**

Adam Ward, a field marketer at Anthropic, recounted the history of his Claude Code sales digest in an article of August 24, 2026. The digest is a Monday Slack message personalized for each sales rep.

**Before automation.** Ward prepared updates for the sales team by hand, a process that he says took him hours each Sunday.

**First tests.** The team piloted the digest with a handful of account executives. They were picked because the team knew they were willing to spend time giving feedback and improving the report, whether by detecting errors or by suggesting ways to expand or personalize coverage.

**The turning point.** By Ward's account, the briefing became useful when recipients started sharing feedback and every correction was turned into an explicit rule for Claude. At the end of the first week the prompt held nine content rules, each traced to a comment from a seller or a manager.

**More editors.** The prompt began life in a shared Google Doc. Once more people needed to edit it, the team moved to GitHub. At the time of the article it was a markdown file that Ward's colleagues ran for their own segments.

**Ward's assessment in August 2026.** Claude had automated the Sunday work, but Ward ranked the recovered hours second. He wrote that he and his team had gained "something much better than time: our output is now more personal, more useful, and more measurable."